**Q: Where in Entra do I see which policy is blocking the Claude Microsoft 365 connector? The sign-in log shows success.**

You're probably on the interactive tab. It holds the member's own sign-in, which usually shows as successful, so a Conditional Access block is rarely there. Look at the requests that Claude's servers make instead:

1. In the Microsoft Entra admin center, go to Sign-in logs and open the User sign-ins (non-interactive) tab.
2. Filter by the affected member.
3. Open the failed entry and select its Conditional Access tab, which names the policy that blocked the request.

Avoid filtering by resource, since that hides some rows. The entry's AADSTS error code also tells you what kind of policy it is.